`result["tool_use_id"]` is the key under which Anthropic's Python loop for async tools (Claude Messages API) stores each result in the dict `last_results`, so a call's newer result overwrites its older one. An empty response is left out of `messages`, and the next results then belong in the same last `user` message, which the loop pops and rebuilds. Overwriting suits a final result that follows a first `running` result. Progress updates need different rules.

```python
if last_results:
    messages.pop()
for result in results:
    last_results[result["tool_use_id"]] = result
messages.append({"role": "user", "content": list(last_results.values())})
```